**Before I refactor our templates: how much can moving the question to the end of a long Claude prompt really change quality?**

In tests, placing the query at the end improved response quality by up to 30 percent. That figure is an upper bound, and the benefit shows especially with complex inputs made of multiple documents.

The finding concerns long context prompting, meaning prompts with large documents or data-rich inputs of 20k+ tokens. For those prompts, the recommended layout puts the long-form data near the top, above the query, instructions, and examples, an order that improves performance across all Claude models. If your templates combine several long documents with one question, they match the case where the effect is most pronounced, so move the question below the documents.